The **Resume setup** banner in Claude for Government appears at the top of the tenant admin pages, and its button opens the tenant setup wizard. It isn't limited to first-time setup. The wizard reads the live state of the tenant, so a later change can bring the banner back. Removing the only routing rule is one example. The banner then stays until the readiness checklist, shown on the wizard's Finish step, is satisfied again.